Karen maintains an MCP server for a game studio whose repository holds tens of thousands of asset and script files. Her first build listed every file as its own entry, and the list grew unwieldy as the project expanded. She would rather describe one pattern that covers them all.

Resource templates, defined in Model Context Protocol (MCP) specification version 2026-07-28, fit this need. A template lets a server expose parameterized resources through a URI template in the RFC 6570 format. Instead of one URI per file, her server can publish this pattern for files in the project directory:

```
file:///{path}
```

A concrete resource URI is constructed by filling in `path`. The arguments of a template may also be auto-completed through the MCP completion API, so the value for `path` can be completed there.